Before letting his analysts connect an AI assistant to company data, a database administrator at a regional airline has one question: could the assistant change or delete records by running the wrong statement?

For the Starburst plugin in the Claude marketplace, the answer lies in the tool that Claude receives. The Starburst MCP server exposes a secure, read-only SQL tool for Claude, which means that queries sent through it read data and do not write it. The plugin's marketplace listing names exactly one tool:

```
readOnlyQuery
```

No tool for inserting, updating or deleting data appears under the listing's Tools heading. The administrator can tell his analysts that `readOnlyQuery` is the route by which Claude runs SQL against Starburst catalogs, and that the listing describes this tool as both secure and read-only.